Artemis, a cybersecurity startup whose protection platform is built on Claude, runs every customer in a SOC2-compliant dedicated single-tenant environment, meaning an environment that serves one customer only. Anthropic's case study on the company states two further points about data handling: customer data is never shared across tenants, and it is never used to train models.